"Fast mode is currently unavailable" is a message that the `/fast` command in Claude Code can show behind an LLM gateway. It means Claude Code didn't send its fast mode availability check, the request it normally makes directly to `api.anthropic.com`, and has no earlier successful check cached. Two configurations lead there. In the first, `ANTHROPIC_BASE_URL` points at the gateway and `ANTHROPIC_API_KEY` holds a gateway-issued key that isn't in the format of an Anthropic API key. In the second, `CLAUDE_CODE_DISABLE_NONESSENTIAL_TRAFFIC` is set, so the check is skipped.